Every time a customer finishes a step in a flat-pack furniture assembly helper, the app rewrites one line of its standing instructions: "Current step: 7" becomes "Current step: 8". After each rewrite, none of the long chat is served from the prompt cache.

The cause is where that line lives. The Claude API renders a prompt as `tools`, then `system`, then `messages`, and caching is a prefix match. The top-level `system` field therefore comes ahead of the entire conversation history, so editing it mid-conversation means every cached turn is re-processed uncached.

The fix is to leave `system` byte-identical and send the changing line after the latest user turn. On a model and platform that support mid-conversation system messages, such as Claude Haiku 5.5, append:

```json
{"role": "system", "content": "Current step: 8."}
```

Claude Sonnet 5 does not accept this message.